Send now is a Claude Code action triggered with ctrl+enter or with the sequence ctrl+x ctrl+s. Version 2.1.281 of Claude Code, Anthropic's agentic coding tool for the terminal, changed what the action does to work in progress. From that release on, using send now moves any running tools to the background. The earlier behavior was to cancel the turn, and 2.1.281 replaced that cancellation.